A pest control company made ten pages for ten nearby towns by copying one paragraph and changing the town name. The office manager wants to know whether that shortcut is a problem, and what other basics a site review would catch.

It fails a check. The audit checklist in the seo-ai-visibility skill of Anthropic's Small Business plugin tests for duplicate content, and its example is the same paragraph across ten location pages with the town swapped.

Several other technical checks sit beside it. HTTPS should cover the whole site with no mixed content, meaning nothing loaded insecurely on a secure page. The layout should be readable and tappable at phone width. Main content should be visible in a couple of seconds on a normal connection. No links should be broken in the main navigation or on money pages, the pages that bring in business.